# How to turn on server-side tool-result clearing in the Claude API

Each tool call an agent makes adds a `tool_result` block to the conversation, and that block counts toward input tokens on every later turn. Tool-result clearing is a beta context edit in the Claude API that swaps old results for short placeholders while leaving the `tool_use` blocks, the record of each call, in place.

**1. Send the beta.** The request needs the beta `context-management-2025-06-27`.

**2. Add the edit.** Put an entry of type `clear_tool_uses_20250919` in the `edits` array of the `context_management` parameter. These Python values are a typical starting point:

```python
betas = ["context-management-2025-06-27"]

context_management = {
    "edits": [
        {
            "type": "clear_tool_uses_20250919",
            "trigger": {"type": "input_tokens", "value": 30_000},
            "keep": {"type": "tool_uses", "value": 4},
            "clear_at_least": {"type": "input_tokens", "value": 10_000},
        }
    ]
}
```

Pass both values as the request's `betas` and `context_management` arguments.

**3. Know when it fires.** Two conditions must hold together: the context has passed `trigger` (30,000 input tokens here), and more than `keep` tool uses (4 here) are on record. The server then replaces the results older than the most recent `keep` with placeholders, and the context shrinks. Token counting, triggering and the pairing of `tool_use` with `tool_result` blocks are handled server-side, so your application doesn't edit the message list to make this happen.

**4. Confirm the effect.** When clearing fires, read `context_management.applied_edits` in the response. It reports how many tool uses were cleared and how many tokens were freed, which lets you see what a given configuration did on a real run.